Forward proxy support in the Claude Enterprise MCP tunnel stack is limited to the stack's connections to Anthropic; nothing else in the stack uses the forward proxy. Whatever proxy you run, have your network team allow those connections. Also ask that the tunnel client's connections carry no time limit and no size limit, since closing one of them ends the calls on it.